Tomás, a bookkeeper, bought extra usage credits for his Claude Max plan ahead of tax season and spent only part of them. With the rush over, he wants to end his subscription and assumes the leftover balance will land back on his card.

It won't. Cancelling a Claude Pro, Max, or Ultra subscription doesn't refund usage credits that the person purchased. The balance remains on the account, but it can be spent only while a paid plan is active, so once his Max plan ends Tomás can't draw on it without an active paid plan. His cancellation takes effect at the end of the current billing period, which gives him until then to put the credits to work. The Claude Help Center article on managing usage credits for paid plans covers their expiration and refunds.